**For coding agents specifically, is reading 80% of input from Claude's prompt cache an ambitious target?**

Most coding agent traffic in Anthropic's data already reached it. The data covers first-party Claude API agent loops that used prompt caching during the 14 days ending August 23, 2026, counted in organization-days, each being one organization's usage for one day. About 72% of coding organization-days read 80% or more of their input tokens from the cache. A six-hour sample looked at requests deep into a loop, with 25 or more prior tool calls. For coding, those requests split into 92% cache reads, 7% cache writes and under 1% uncached input.